**Exercise: read the fingerprints and decide the fate of a CA**

*Setting.* A Helm install of a Claude Enterprise MCP tunnel, named `mcp-tunnel`, ran setup with another tunnel's ID, so that other tunnel is the wrong tunnel. During the repair, an Owner found the install's certificate authority (CA) fingerprint revoked under **Certificates** on the correct tunnel. The team replaced the CA that setup created and wrote down the old fingerprint, A. The replacement CA has fingerprint B. The repair instructions cover research preview tunnels only on release 3.0.0 or later.

The wrong tunnel has three installs of its own:

| Install | State | Fingerprint |
|---|---|---|
| `tunnel-east` | running | C |
| `tunnel-west` | running | D |
| `tunnel-spare` | stopped | A |

*Questions.* Which fingerprint stands for the corrected install? Which installs are compared? Is the CA revoked on the wrong tunnel?

*Solution.* Fingerprint A stands for the corrected install. When the CA was replaced for this reason, the recorded old fingerprint is the one used in both the comparison and the revocation on the wrong tunnel.

All three installs are compared, because stopped installs belong in the comparison. Each fingerprint is printed with that install's own name, so `tunnel-spare` takes the place of `mcp-tunnel` in the command for that install.

The CA stays on the wrong tunnel, since `tunnel-spare` prints A. Had no install there matched, an Owner would revoke the CA with fingerprint A on the wrong tunnel's page.

*Cost of a wrong answer.* Requests fail immediately on any install that still uses a revoked CA. They keep failing until an Owner adds the CA again or the CA is replaced.